**If data has to be deleted eventually, can't the eval just be run while it still exists?**

It can be run, but it won't be there for the next change. An eval for a Claude app is used to check whether a model migration, a prompt rewrite or a new tool helped, so you will want it again later. One built on production data that can't be kept can't be re-run next quarter. That makes it worse than a synthetic eval you can keep, even though production logs are the highest-fidelity source of inputs and synthetic cases are lower.

Check for a retention policy before pulling a sample. If one applies, an option is to rewrite each real input into a synthetic one with the same shape and difficulty and the identifying content replaced.